Two model gateways can see different request bodies from a self-hosted Claude Managed Agents server. A gateway accepting the same requests as the Claude API gets a certain field, just as the Claude API and Microsoft Foundry do. A gateway taking another request format never gets it, and neither do Amazon Bedrock and Claude Models on Google Cloud (Google managed). The field in question is `metadata.user_id`.